**Q: We share a Kubernetes cluster across teams. What keeps Claude Code in auto mode from stepping on other people's workloads?**

Auto mode's classifier model reviews actions and blocks several cluster and remote-access operations by default:

- Writes to a shared compute cluster that reach beyond the resource you named, such as a label selector or `--all` that catches other users' jobs
- Creating Kubernetes resources that run on every node or intercept cluster traffic, such as DaemonSets and admission webhooks
- Interactive shells or port-forwards into a sensitive remote target
- Tunnels or reverse shells that make a local service reachable from the public internet

Sensitive remote targets depend on environment entries that you can narrow to concrete names. Deleting the exact jobs Claude created earlier in the same session is allowed by default.